Chronic small stoppages show up as an asset that fails often but loses few minutes in total. Compared with one or two catastrophic failures, this is usually the more fixable problem, often traced to a preventive maintenance (PM) interval, an adjustment, or a design issue people have come to live with. When a machine scores high on frequency and on minutes together, it is the genuine bad actor and the decision is easy. These interpretations are the ones given by bad actor mode, the batch mode of the breakdown-diagnosis skill in the Claude for Manufacturing plugin.